**How to retire hand-placed cache markers from a Claude API chat application**

Many chat backends cache conversation history by marking the newest turn on every request. A `cache_control` marker on a content block is an explicit breakpoint: the Claude API caches the prompt prefix up to that point. The manual pattern looks like this in pseudocode:

```
messages[-1].content[-1].cache_control = {"type": "ephemeral"}
```

Automatic caching produces the same placement with no marker bookkeeping, which makes it the right default for multi-turn conversations. To switch:

1. **Confirm support.** Check that your model and platform offer automatic caching. Where they don't, the top-level field is rejected and you should keep the explicit markers.
2. **Add the field to the request.** In the JSON body, put `"cache_control": {"type": "ephemeral"}` at the top level rather than on a block. From then on, the system marks the last cacheable block and shifts the breakpoint forward with each new turn.
3. **Delete the code that marks the latest turn.** The system now does that job.
4. **Count the markers you kept.** Explicit markers and automatic caching can share a request, for example a marker on the system prompt. A request has 4 breakpoint slots, and if explicit markers fill all 4, adding the top-level field returns a 400.
5. **Look at the last block.** A leftover marker there whose time to live (TTL) differs from the top-level field's TTL also returns a 400.
6. **Verify.** Send a follow-up turn and check that `cache_read_input_tokens` in the response's `usage` object is above zero.